**Q: An older Claude Code install running with `-p` prints "Your account does not have access to Claude. Please login again or contact your administrator." I assumed my account lost access. Is that what it means?**

On versions before v2.1.287, that sentence was how Claude Code worded a revoked OAuth token in non-interactive mode (`-p`) and the Agent SDK. So on such an install it can mean that the saved login is no longer valid. From v2.1.287, the revoked message starts with `Failed to authenticate: OAuth token revoked.` and names the cause directly. If your command uses a saved login, run `claude` in the same environment, complete `/login`, and then run the command again.